`clear_tool_inputs` is an option of the `clear_tool_uses_20250919` strategy in the Claude API's beta context editing feature. Setting it to `true` makes the API clear both tool results and tool calls, where tool calls means the tool use parameters. Without that setting, the strategy follows its default behavior and removes tool results only, leaving the parameters of the calls in the context.